While reviewing a pull request, Mei noticed that a teammate's script for fetching one organization member from Anthropic sent a header containing a date. She wondered whether it was mandatory or left over from copied code, and what value it should hold.

That header is `anthropic-version`. On the Claude API's Get User endpoint (`GET /v1/organizations/users/{user_id}`, in the beta organization API), it is a string header and it is optional. Anthropic's example request for the endpoint does include it, with the value `2026-10-21`:

```bash
curl https://api.anthropic.com/v1/organizations/users/$USER_ID \
    -H 'anthropic-version: 2026-10-21' \
    -H "Authorization: Bearer $ANTHROPIC_API_KEY"
```

Mei's review comment can therefore say two things: Get User does not list the header as required, and a script sending `anthropic-version: 2026-10-21` matches the example. If the teammate keeps the line, the value is passed as a plain string in the form shown.